Using Claude through AWS does not always mean that AWS processes the inference data. That holds for Amazon Bedrock, where the processor is AWS and inputs and outputs are not retained by Anthropic. After a migration to the Anthropic-operated offering, Anthropic handles that data itself, acting as an independent data processor. The offering in question is Claude Platform on AWS.